To attribute a Claude API request to a particular end-user of your product, or to a company you resell Claude access to, send an identifier for that entity with the request. Three kinds of request support this: Messages, Message Batches and token counting. The identifier is the `id` of a user profile, the record that stands for an entity the platform serves, and the header that carries it is `anthropic-user-profile-id`.